`anthropic-version` and `x-api-key` are the two headers listed for the Compliance API endpoint that downloads a Claude-generated file, `GET /v1/compliance/apps/chats/generated-files/{claude_gen_file_id}/content`. Both take string values. Of the two, `x-api-key` is marked optional, while `anthropic-version` carries no such marking. This Claude API endpoint returns the binary content of a file the assistant created via tool use.